**Briefing: ITGC testing and how findings are graded**

*Subject.* The finance plugin in Anthropic's knowledge-work-plugins repository includes a skill named sox-testing, which generates samples, workpapers and control assessments for SOX 404 testing. One of its control areas is `itgc`, short for IT general controls.

*What gets tested.* The skill's ITGC template gives Claude five test steps to provide. Testers examine how user access is provisioned and de-provisioned, and they verify that privileged access is reviewed. They test the approval and testing of changes under change management. They verify that batch jobs are monitored and that exceptions are handled. Finally, they test the procedures for backup and recovery.

*How findings are graded.* Step 6 of the workflow, Document Control Assessment, instructs Claude to classify whatever deficiencies are identified. Its three categories are Deficiency, Significant Deficiency and Material Weakness.

*The two higher grades.* In the skill's words, a Significant Deficiency is "A deficiency (or combination) that is less severe than a material weakness but important enough to merit attention by those responsible for oversight." A Material Weakness is "A deficiency (or combination) such that there is a reasonable possibility that a material misstatement will not be prevented or detected on a timely basis." Since each definition includes combinations, either grade can describe several deficiencies taken together as well as one alone.

*Limits.* The skill does not provide audit or legal advice. It says that all testing workpapers and assessments should go to qualified financial professionals for review before they are used in audit documentation.